`content_block_start` is the event in which Python SDK code spots a handover under server-side fallback, the Claude API beta that retries a refused request on another model. The handler takes the block from `event.content_block` and tests its `type`. For a block of type `fallback`, it stores `block.to.model`, the model taking over.

```python
for event in stream:
    match event.type:
        case "content_block_start":
            block = event.content_block
            if block.type == "fallback":
                model = block.to.model
```